A request that changes a service account's workspace role in the Claude API may include a version string and a list of beta values as headers, and neither is mandatory. The string, for example `2026-10-21`, goes in `anthropic-version`. The list is an array of `AnthropicBeta` values and goes in `anthropic-beta`. Both headers are marked optional on Update Service Account Workspace Member, which belongs to the beta organization API.